**Q: I assumed the new MCP infrastructure group would start a fresh repo and rebuild all the tooling from zero. Is that the plan?**

That isn't the plan. The charter of the Model Context Protocol (MCP) Infrastructure Working Group says that initial work should build on the [modelcontextprotocol/access](https://github.com/modelcontextprotocol/access) GitHub repository and on the existing service repositories. The access repository is also where access for the group's own members is managed.

This matches the group's wider approach. It should start with gaps and repeated manual work, and infrastructure that already works well should stay in place. Any change to an existing setup or its ownership should be agreed with the owners, and taking over services or requiring migrations without their agreement is out of scope.